A lawyer opening the memo first sees the work-product header, review date, the company's side for IP (Granting / Receiving / Both) and governing law, and then the bottom line:

```markdown
## Bottom line

[Two sentences. Can the IP allocation stand? What has to change first?]

**Issues:** [N]🔴 [N]🟠 [N]🟡 [N]🟢

**Approval needed from:** [name, per practice profile]
```

After it come `## Assignment gap check`, `## Clauses by severity` (Critical to Low), `## Cross-clause consistency`, `## Jurisdiction note` and `## Approval routing`. This layout is the memo template of the `/ip-clause-review` skill in Anthropic's claude-for-legal repository.